**Opus 5.6 advisor rejected although the pairing looks legal**

*`claude-haiku-5-5` runs the request, `claude-opus-5-6` advises, and I still get a 400. What did I miss?*

The pairing is fine. In the Claude API advisor tool (beta), `claude-mythos-5`, `claude-fable-5`, `claude-opus-5-6`, `claude-opus-5-5` and `claude-opus-5` are valid advisors for every supported executor (the request's `model`) except `claude-fable-5-1`, `claude-mythos-5-1`, `claude-fable-5-2` and `claude-mythos-5-2`.

Check data retention next. Claude Opus 5.6 requires it as an advisor, and an organization that doesn't meet that requirement gets `400 invalid_request_error`, the same error as an invalid pairing. In that case, use `claude-opus-5-5`:

```json
{
  "type": "advisor_20260301",
  "name": "advisor",
  "model": "claude-opus-5-5"
}
```